**Local and cloud sessions in Claude Desktop: where code is processed**

A session is one conversation in the Code tab of Claude Desktop, which is Claude Code in the desktop app. Local sessions process code locally. Cloud sessions process it on Anthropic-managed infrastructure, unless the organization routes them to a self-hosted environment. A self-hosted environment doesn't keep everything in-house, though: cloud sessions send conversations and code context to Anthropic's API for processing whether they run on Anthropic's infrastructure or in a self-hosted environment.